**Q: How can I see who's using Claude Code day to day, and what it costs us?**

Two insights in Activity Metrics, Claude Code's built-in productivity metrics tracking, answer those questions. Activity trends monitor daily active users and sessions, which lets you see adoption patterns. Spend tracking shows spending at two levels, organization-wide and per user, with daily granularity. An engineering leader can therefore follow how many people are active in Claude Code each day and view spending by day for the whole organization or for a single user. Anthropic lists both insights in the ROI chapter of its guide "Scaling agentic coding across your organization."